Two checks are worth making before a `role: "system"` message sets `output_config.effort` in an InvokeModel call to Claude on Amazon Bedrock (`bedrock-runtime`). Does the request send the `mid-conversation-output-config-2026-07-01` beta? Does the model support per-message effort, a beta feature, on this endpoint? A "no" to either can lead to a 400 error. With the system message at index 2, it reads `messages.2.output_config: Extra inputs are not permitted`, following the pattern `messages.N.output_config: Extra inputs are not permitted`.